A bioinformatics freelancer is refactoring a sequencing pipeline in her terminal when her coding assistant behaves oddly. She starts copying chunks of the session into a text file so that she can attach them to a problem report.

Claude Code can send the session itself. At the Claude Code prompt she types either command:

```
/feedback
```

```
/bug
```

She has used Claude Science with her personal account, which is on a Max plan. For people who have used Claude Science with a personal account on a Pro, Max, or Ultra plan, submitting feedback with `/feedback` or `/bug` sends the report and the entire current conversation to Anthropic. Both go toward future improvements to Anthropic's products and safety models. She should submit knowing that every turn of that conversation travels with her report, and not only the part that went wrong.